**Two edits that move a locked project to the 1.x Claude SDK**

Getting a locked Python project onto the 1.x Claude API client takes a manifest edit followed by a lockfile refresh. A Poetry project writes `^1.0` and then runs `poetry lock`. Teams that pin exactly look up the newest 1.x release with `pip index versions anthropic` and write `anthropic==` followed by that version. Compatible-release files use `anthropic~=1.0`, and range-style files use `anthropic>=1,<2`. Depending on the project's tooling, the refresh command may instead be `uv lock`, `pip-compile` or `pipenv lock`. The line being changed in every case is the `anthropic` requirement.